A payroll service for small dental practices has Claude Opus 5.5 (`claude-opus-5-5`) fill in the same enrollment form hundreds of times a month. The steps live in a prompt, and the developer wants the filling done identically on every run.

An Agent Skill with a bundled script suits this job. A Skill is a directory built around a `SKILL.md` instruction file, and it can carry executable code such as `scripts/fill_form.py` or `validate.py`. When the instructions mention a script, Claude runs it using bash, which gives a deterministic operation without loading the script's code into context. Among the content types a Skill can hold (instructions, code, resources), code is the one to pick for reliability.

On the Messages API, the request lists the Skill's `type` and `skill_id` in `container.skills` and includes the code execution tool, because Skills run in that tool's container.